**How the commerce-agents reference agents keep their tool surface fixed**

Which tools a reference agent in anthropics/commerce-agents exposes is determined by its config. Manifests switch tools on individually. In the SDK runtimes, the names of the registered tools form an allow-list. Web search shows how the rule works for an optional tool: the shopping or merchant agent has no web search tool under the default config, and it gains one when a setting that defaults to off is enabled. That setting is `enable_web_search`.